"Why did it stop at the basics?" asks a developer at a ferry operator, who requested a screen for passenger numbers and hoped for filters, comparisons and drill-downs. The prompt asked for none of them.

With current Claude models, work beyond what a task strictly requires should be requested explicitly. Relying on Claude to infer that ambition from a vague prompt is less effective. Anthropic's prompting guidance contrasts two versions of this kind of request.

Less effective:

```text
Create an analytics dashboard
```

More effective:

```text
Create an analytics dashboard. Include as many relevant features and interactions as possible. Go beyond the basics to create a fully-featured implementation.
```

The added sentences state the scope that the developer had in mind. For the ferry screen, he can use the second version and also name the filters and comparisons he wants.